Opening Claude to a sorted list instead of a full inbox takes a single setup request in Claude Cowork, such as: "Set up a scheduled task for every weekday at 8am: read my Gmail, issue tracker, and Slack and run /brief in daily mode to write a memo with what's due today, what's new, and what's urgent." The schedule and tool names can be swapped for the user's own. The memo then appears unprompted, produced by the Legal plugin's `/brief` skill running in daily mode.